A coffee roaster's data team detects new Claude conversations by checking for a start timestamp it has not seen before. Over time, old conversations trigger the "new" path again.

The timestamp is `created_at` on local sessions (conversations run on users' machines) in the Claude Enterprise Compliance API, and it is not a fixed start time. It is the UTC time of the earliest Claude API call still retained. As older calls pass the retention period, the value moves forward. For a session already running when capture began for the organization, it is the time of the first captured call.

When walking `GET /v1/compliance/apps/sessions/local` again later, the team should deduplicate on `id`. That value should be stored and compared as an opaque string, with no parsing of its prefix or length, because the format might change without notice.